**I already know I want to rewrite the system prompt. Why is `/claude-api hillclimb` asking about objectives before it asks what to edit?**

The goal comes first because the loop behaves differently depending on it. A hillclimb repeatedly runs a fixed eval on your Claude app, changes one part and re-runs, and a climb that raises a score steers differently from one that cuts cost or latency. The goal question is therefore settled before anything else, and the question of which part of the app to change, such as your system prompt, follows it. The options aren't abstract either: they are drawn from the metrics and performance fields that your eval actually records, so you choose among things it can measure.